**Does the coordinator have to re-brief a helper the second time around?**

*Picture a code review in Claude Managed Agents. A subagent studies the billing module and reports three bugs. Later the lead agent wants a suggested fix for the second bug. I'd guess it starts a blank helper and explains everything again.*

It doesn't need to. Each agent in a multiagent session of Claude Managed Agents (beta) runs in a thread, its own event stream with its own conversation history, and threads are persistent. The coordinator (the agent that delegates) can send a follow-up to the subagent it called earlier, and that subagent still has its prior turns. The request about the second bug goes to the helper that already read the billing module.